**I'm new to skills and want a real example. What sits at the very top of the SKILL.md for the cookbook's financial ratios skill?**

The file for the analyzing-financial-statements skill in Anthropic's claude-cookbooks repository begins with frontmatter, a short block of fields set between two `---` lines ahead of the main text. It holds exactly two fields, `name` and `description`:

```yaml
---
name: analyzing-financial-statements
description: This skill calculates key financial ratios and metrics from financial statement data for investment analysis
---
```

The `name` value is the same as the name of the folder that holds the file, and the `description` is one sentence stating what the skill does. After the closing `---`, the body starts with the heading "Financial Ratio Calculator Skill".